While building an admin screen for a marketing agency's agent, a developer sketches three features: a button that reveals the stored Slack credential, a table that pairs each credential with its service, and a background job that renews credentials periodically.

Vaults in Claude Managed Agents, the stores that hold a session's credentials, change all three plans. Credentials are write-only, so a value added with `vaults.credentials.create()` can't be read back, and the reveal button has nothing to show.

The other two features are covered for MCP credentials, the ones that authenticate to MCP servers through which an agent reaches services like Slack. They are matched to servers by URL, so the thing to get right is that the credential's URL matches the server that the agent declares. They also refresh automatically, which removes the need for the renewal job.